**`Read` deny rules and `.gitignore` in Claude Code**

`Read` deny rules, placed in `permissions.deny` in Claude Code settings, block Claude from opening the files they match. They are the tool for paths that are checked into the repository, such as a vendored SDK or committed generated code. Paths already in `.gitignore`, for example `node_modules/`, `dist/`, and `build/`, are handled differently: Claude's content searches respect `.gitignore` by default, so those paths stay out of search results.